Judgment that used to live only in people's heads at Cox Communications can be written down by business users as reusable skills for the company's pilot go-to-market agent, such as interpreting competitive data and turning it into actions. Most of these skills are ones the agent may use but is not required to, and it can change them as it learns from results. The place where they are documented is the "Skill Studio," built by Accenture, according to Anthropic's case study dated June 29, 2026.